A QA engineer watches a coding session go off track and wants a record of what happened. Until now, she has pasted screenshots and chunks of the conversation into a document by hand.

In Claude Desktop 20.3155.0 or later on third-party (3P), she can save a feedback report on the Code session instead, with **Send feedback** or this command:

```
/feedback
```

Claude Code writes her words and the session's transcript to a zip file in `~/.claude/feedback-bundles/`, with known API keys and tokens removed. Despite the button's name, Claude Code doesn't send the report to Anthropic. If the session runs over SSH, the zip file is on the remote host, so she should look for it there. Claude Code's own cleanup can delete older reports, and setting `disableNonessentialTelemetry` to `true` turns the reports off.